**Q: We use Bedrock in production and also have an old Anthropic organization from a prototype. Can we convert that one for Claude Platform on AWS, and which regions can we use?**

Conversion isn't possible. Signing up for Claude Platform on AWS creates a new Anthropic organization, and existing organizations can't be converted into one. This differs from Amazon Bedrock, where neither `bedrock-mantle` nor `bedrock-runtime` requires an Anthropic organization at all.

As for regions, Claude Platform on AWS is available in all AWS commercial regions. The region goes into the base URL, `aws-external-anthropic.{region}.api.aws`. Bedrock has its own region list, published by AWS, so treat region availability as one of the things that changes when you migrate.